Tokens are the unit in which Claude usage is measured. A token is a chunk of text, often a word or part of a word, paired with a numerical ID. Token counts affect both how quickly a Claude user reaches a rate limit and how large an API bill turns out to be. Someone monitoring spending or wondering when a limit will kick in is therefore tracking tokens.